An online shop's inventory agent talks to five suppliers, and all five tokens are stored together. One supplier has been dropped. The developer wants to retire that token alone, and his rough plan is to tear down the whole store and rebuild it with four.

Claude Managed Agents lets him act on the one secret. The store is a vault, holding credentials that Anthropic manages on his behalf, and each token is a credential with its own delete and its own archive operation:

```
DELETE /v1/vaults/{vault_id}/credentials/{credential_id}           DeleteCredential
POST   /v1/vaults/{vault_id}/credentials/{credential_id}/archive   ArchiveCredential
```

These are separate endpoints, and he chooses between them. In the Python SDK they are `client.beta.vaults.credentials.delete` and `client.beta.vaults.credentials.archive`. The product is in beta; the SDK supplies the `managed-agents-2026-04-01` beta header for vault calls.